# What the SDK thread helper automates in Claude API message threads

Message threads are a beta feature of the Messages API, available on the Claude API, Claude Platform on AWS, Claude Models on Google Cloud (Anthropic managed) and Microsoft Foundry. A thread keeps a conversation on the server for a short time. A *create* request carries the whole conversation, while a *continue* request carries only new messages and the previous response `id`:

```json
{"thread": {"type": "create"}}
```

```json
{"thread": {"type": "continue", "previous_message_id": "<previous id>"}}
```

The SDK's thread helper chooses between these two forms for you. Its first turn creates the thread. Later turns continue it, sending just the new messages with `system` and `tools` omitted. Every request that uses the thread gets the `message-threads-2026-08-12` beta header from the helper.

Recovery is partly automatic too. Three error codes on a continue request trigger a *replay*, in which the helper sends the full conversation once in a new create request:

- `thread_not_found`
- `thread_already_continued`
- `thread_continue_in_flight`

When earlier turns go out again, as in a replay or the first turn of a fork (a copy of the thread), the helper strips the `cache_control` breakpoints from those turns. It doesn't alter your newest messages, `system`, `tools` or the top-level `cache_control`.

A response that stops with `pause_turn` needs no new input to proceed. Calling `send()` with no messages resumes it. Go and C# spell the method `Send()`, and Ruby spells it `send_message()`.

Developers who use the SDK's beta tool runner get a thread without asking, because the runner uses one by default. The default can be switched off when the runner is created, with `tool_runner(..., thread=False)` in Python or `toolRunner({ ..., thread: false })` in TypeScript.